# Search checklist before upgrading a Go codebase to Claude API version 2026-10-21

Run these searches before moving to Go SDK v2, the first major version that uses API version `2026-10-21`. Apart from the one exception in search 4, each search targets beta union code. A union type holds one of several variants in fields named `Of...`.

**1. Calls that must lose their `type_` argument.** Required one-value type fields are constants in v2, so these five constructors no longer take one:

- `BetaManagedAgentsEventParamsOfUserToolConfirmation`
- `BetaManagedAgentsEventParamsOfUserDefineOutcome`
- `BetaManagedAgentsDeploymentInitialEventParamsOfUserDefineOutcome`
- `BetaManagedAgentsMultiagentRosterEntryParamsOfBetaManagedAgentsAgents`
- `BetaManagedAgentsMultiagentRosterEntryParamsOfBetaManagedAgentsAdvisors`

**2. Calls that must be rewritten.** Four constructors had no other argument and are removed:

- `BetaManagedAgentsEventParamsOfUserInterrupt`
- `BetaManagedAgentsMultiagentRosterEntryParamsOfBetaManagedAgentsMultiagentSelfs`
- `BetaManagedAgentsCredentialNetworkingParamsOfUnrestricted`
- `BetaOutputBehaviorParamOfCreateNew`

Assign a pointer to the empty struct instead, as in `BetaManagedAgentsEventParamsUnion{OfUserInterrupt: &anthropic.BetaManagedAgentsUserInterruptEventParams{}}`.

**3. Names whose spelling depends on the v2 release.** The latest version removes a stray `s`, and older v2 versions keep it.

| Older v2 | Latest |
| --- | --- |
| `OfBetaManagedAgentsAgents` | `OfBetaManagedAgentsAgent` |
| `OfBetaManagedAgentsAdvisors` | `OfBetaManagedAgentsAdvisor` |
| `OfBetaManagedAgentsMultiagentSelfs` | `OfBetaManagedAgentsMultiagentSelf` |
| `OfBetaManagedAgentsAgentWithOverridess` | `OfBetaManagedAgentsAgentWithOverrides` |
| `OfBetaManagedAgentsModelConfigsEffortBetaManagedAgentsEffortLevel` | `OfBetaManagedAgentsModelConfigEffortBetaManagedAgentsEffortLevel` |
| `OfContainers` | `OfContainer` |

The two roster constructors at the end of list 1 are named after the first two rows, so in the latest version they end in `Agent` and `Advisor`. The remaining four fields have no constructor in v2. When Go reports one of these names as `undefined` or as an `unknown field`, try the other spelling.

**4. A match to skip.** The `OfContainers` rename applies to the beta unions only. `MessageCreateParamsContainerUnion` still spells it `OfContainers`, so review those hits by hand rather than replacing them all at once.